`srt-win.exe` is the Windows helper program of Anthropic Sandbox Runtime (srt). It is bundled with the npm package in x64 and arm64 builds, so Windows requires no additional dependencies. A one-time elevated setup step named `windows-install` is still required before the sandbox can be used there. On macOS, srt also needs no additional dependencies, since it uses `sandbox-exec` with custom profiles.